**BAA coverage and mobile app access**

The features covered by a HIPAA-ready Claude organization's business associate agreement (BAA) stay the same whether Claude Mobile apps are blocked or allowed for work accounts. An Owner, a Primary Owner, or someone in a custom role with Owner access can tighten or loosen mobile access without altering that coverage. They do so through the Mobile app restriction setting.